Claude can stop working in a Slack thread in a way that only a new thread fixes. In that case the thread's Claude Tag session has closed and moved to the archive, with the full transcript kept on Anthropic's side, down to the message that was removed from Slack. The trigger is someone deleting the thread's first message. Deleting a later reply doesn't have this effect.